Ana leads early discovery at a small biotech and needs a shortlist of compounds for high cholesterol. Normally her team tracks targets, structures and compound data in separate spreadsheets.

With the ToolUniverse desktop extension installed in the Claude Desktop App, Claude can run this as a target-to-candidate workflow. It queries disease-target associations through the OpenTargets API, retrieves protein structures from RCSB PDB, analyzes molecular interactions with ChEMBL compound data, predicts binding affinities with integrated ML models and generates hypotheses for therapeutic development. Ana can start with this prompt:

```
Identify targets for hypercholesterolemia, prioritize one using evidence from OpenTargets and literature, then screen known drugs and close analogs, and rank candidates by predicted binding and ADMET tradeoffs. Provide intermediate evidence and a final shortlist.
```

The last sentence asks for the evidence along the way as well as the ranked candidates.